A sales operations analyst inherits an older Claude add-on in which each shortcut is one small file. He is about to build a new add-on and asks whether the old style still runs and whether he should copy it.

The older style is the legacy `commands/` directory of single-file `.md` slash commands. The create-cowork-plugin skill in Anthropic's knowledge-work-plugins repository says this format still works in Claude Cowork plugins, so the inherited plugin can stay in use.

New plugins should use `skills/*/SKILL.md` instead, and the skill gives two reasons. The Cowork UI presents both formats as a single "Skills" concept, and the skills format supports progressive disclosure via a `references/` folder kept beside each `SKILL.md`. When Claude builds a plugin with this skill, it is told to scaffold with `skills/*/SKILL.md` and not to create `commands/` unless the user explicitly needs the legacy single-file format.